**Choosing a Windows backend for srt: `srt-win` or `mxc`**

On Windows, the Anthropic Sandbox Runtime (srt) honours the cross-platform `filesystem` and `network` blocks and keeps Windows-only settings under `windows`. There, `windows.backend` is either `'srt-win'` (the default) or the experimental `'mxc'`. Four questions help with the choice.

**Does the host have MXC's BaseContainer tier?** The `'mxc'` backend requires it and never uses the AppContainer tiers. In return, the OS applies each command's policy, with no install step, sandbox user or ACL changes.

**Is the working feature set enough?** The srt README lists these as working under MXC:
- the network fence, where only the proxy is reachable
- reads everywhere on the system drive except the deny-list
- writes only inside `allowWrite` and the host's temp folder, by its full path
- per-command `allowRead`/`allowWrite`
- credential masking of environment variables
- tools such as cmd, PowerShell, git, node and whoami

**Does the configuration use a refused setting?** MXC cannot express three settings with their usual meaning, so they produce `backend_unsupported`: `network.tlsTerminate` (no credential masking of request headers), `network.allowLocalBinding: true` at either level (nothing outside can connect in), and session-level `filesystem.disabled` (MXC is allow-list both ways, so the nearest request would restrict). Per command, `filesystem.disabled` keeps the session's policy, as on srt-win.

**Does the work need MSYS2?** Programs using `msys-2.0.dll` crash at startup under MXC with `0xC0000005` and no crash record. That covers Git Bash, the tools in Git for Windows' `usr\bin`, and hooks or aliases run through `sh`. Native `git.exe` runs, with cmd or PowerShell as the shell.

When `'mxc'` cannot run the configuration, `initialize()` throws a `WindowsSandboxError` with code `backend_unsupported`. The backends never substitute for each other; the caller chooses the next step.